# Claude Managed Agents: The Core Model

Claude Managed Agents is Anthropic's hosted runtime for agents that keep state and use tools. Anthropic operates the sandbox, executes the tools, and manages context. A developer who needs full control over the agent loop and over deployment should use the Claude Agent SDK instead.

Four concepts organize the runtime.

- **Agent.** The model, system prompt, tools, MCP servers, and skills. One ready-made set of tools is `agent_toolset_20260401`, which supplies eight: `bash`, `read`, `write`, `edit`, `glob`, `grep`, `web_fetch`, and `web_search`.
- **Environment.** A configured container template that specifies packages and network access.
- **Session.** A running instance of an agent inside an environment, which carries out a specific task and generates outputs.
- **Events.** The messages that pass between your application and the agent, including user turns, tool results, and status updates.

The pieces combine in a fixed way. Pairing an agent with an environment yields a session. Your application attaches data to that session as resources, and it then drives the work by sending events and reading back the stream.

The Claude Cookbook tutorial "Build a data analyst agent with Claude Managed Agents," published April 8, 2026, applies all four concepts in Python. It takes an uploaded CSV, or a zip of CSVs, and produces a narrative HTML report with interactive charts, relying on a sandboxed environment and file mounting. Its setup installs two packages and selects the model `claude-sonnet-5-5`:

```python
%pip install -q "anthropic>=2.0.0" python-dotenv
```

```python
from anthropic import Anthropic
from dotenv import load_dotenv

load_dotenv()
client = Anthropic()
MODEL = "claude-sonnet-5-5"
```